With a meeting about to begin, a startup founder runs setup for the product-legal plugin in Anthropic's claude-for-legal repository and wants to know how much time it will take before committing. The cold-start-interview skill is written so that this choice comes first. It tells Claude to show a "fork-first" preamble, an opening that presents the two setup paths, before asking anything else. The preamble is limited to 3-4 short lines.

Those lines say who the plugin is for, describe a 2-minute setup and a 15-minute setup, and end with: "Quick or full? (Upgrade any time with `/cold-start-interview --full`.)"

Claude is then told to wait for the user's pick before showing anything else. The orientation to the plugin and the first interview question come only after the founder has chosen quick or full.